The microsoft-ads-budget-bidding skill is included in Microsoft Ads Optimizer, the plugin that Automations.app lists in the Claude marketplace. It evaluates Microsoft Ads budgets and automated bidding, along with target CPA, target ROAS and marginal efficiency, and it carries out this evaluation without spending money.